The `read_only` field on a Claude Tag Bundle credential is `true` when the Claude Tag API can neither update nor delete that credential. One example is a credential of a type that the API can't add. The Java and PHP SDKs name the field `readOnly`, while C# and Go use `ReadOnly`. The Claude Tag API is in beta and available only to Claude Enterprise organizations.